Suppose you have a Claude Code session open and want Claude to look at your branch's CI every 15 minutes, pull the log of any failing job, fix the problem and push, without you retyping the request. The command for repeating a prompt on a timer within an open session is `/loop`:

```text
/loop 15m check CI on this branch, and if it's red pull the failing job's log, fix it and push
```

One caution applies: each run counts as a new turn in the current session, which makes a long conversation the wrong place to leave one going.